**Which Claude Code sessions `denyInsteadOfPrompting` affects**

*I figured `denyInsteadOfPrompting` was only for headless scripts. I want denials in one scripted run, but normal prompts when I'm at the keyboard.*

The setting reaches much further than scripts. `permissions.denyInsteadOfPrompting` (Claude Code v2.1.319 or later) covers `-p` runs, interactive terminal sessions, the VS Code extension, both local and SSH sessions in the Desktop app, subagents, and agent teams. Putting it in your user settings would remove prompts from your interactive work too.

For a single non-interactive run, skip the setting and pass `--permission-prompts none` together with `-p`:

```bash
claude -p "Run the tests and summarize failures" --permission-prompts none
```

That run denies anything that would have prompted, while your other sessions keep asking as usual.